**Blocking a routine that goes by several names**

A release manager, Dmitri, wants Claude Code to keep Claude away from his team's production deployment routine. It can be referred to in more than one way, and he has started listing every variant he can think of in his deny rules, worried that he'll miss one.

The routine is a skill, and the parameter form of the permission rule solves the problem. Writing `skill:` before the name inside the parentheses targets the skill itself:

```text
# Deny rule
Skill(skill:deploy)
```

With this deny rule, Claude Code blocks the `deploy` skill whichever of its names Claude calls it by, including its alias and its display name. Dmitri can replace his hand-made list of variants with this one line.